**What the GitLab connector gives Claude Tag**

In Claude Tag, people work with Claude by mentioning `@Claude` in channel threads, and a connector gives Claude a credential for an outside service. The GitLab connector holds exactly one access token. With it, Claude can read and search projects, manage issues, comment on merge requests, and check the status of pipelines. Every one of those actions goes through the GitLab REST API.

The token is applied outside the place where Claude runs its work. Agent Proxy, which operates at the network boundary outside the sandbox, injects the token automatically into each API request headed for your GitLab host.

The connector's main limit is that it is API-only: the token authenticates GitLab API requests and does not authenticate git. Over HTTPS, cloning a private project fails, and pushing to any project fails, even when the connector is in place and working. A repository that has to be cloned into the session workspace must be connected through GitHub instead.

A plugin can accompany the connector. If your plugin marketplace includes a GitLab plugin, add it on Claude Tag's **Skills and plugins** tab and pair it with the connector so that Claude knows how to call the API. The plugin is optional, and the connector works without it.